# Questions and answers: MCP servers in Claude Desktop, October 2026

MCP servers supply tools to Claude Desktop. The answers below cover v2.37337.1 (2026-10-13) and v2.42304.0 (2026-10-15). "3P" means third-party deployments.

**Why did my OAuth-protected connector ask me to sign in again?**
On 3P deployments, v2.37337.1 made these connectors request one new sign-in after the update. They also ask again whenever a connector's URL changes.

**What happens to a `managedMcpServers` entry with a malformed `toolPolicy`?**
Earlier versions dropped the entry. From v2.37337.1 on 3P deployments, the entry was kept with that tool, or every tool, blocked, and a configuration error was reported.

**My older entry form used to show a deprecation notice. Where did it go?**
Older `managedMcpServers` entry forms stopped being accepted on October 7, 2026. As a breaking 3P change, v2.37337.1 removed the notice and reported such values like any other invalid value. The same happened to string or list header maps, `inferenceGatewayAuthScheme: "auto"`, the `ask-session` permission value, and the `orgPluginSettings` record form.

**Why is "Always allow" missing from MCP tool prompts in Code?**
On 3P deployments, v2.42304.0 applied `mcpPersistentAlwaysAllowEnabled` to Code sessions on the device, in WSL and over SSH. When it is `false`, the prompt offers "Allow for this session" instead.

**Can a scheduled task still get a lasting approval in that case?**
It can only when `mcpScheduledTaskApprovalLifetimeDays` is set to one day or more.

**Why does Settings › Import not list the third-party app's local MCP servers?**
For organizations under the HIPAA restriction, v2.42304.0 stopped offering them there.